design-website is the item in the Claude marketplace's Beehiiv plugin that gives a beehiiv website a distinctive look. The look is meant to fit three things about the newsletter: its subject, its audience and its voice. The design comes from a palette and type plan that the publisher reviews, and it is applied to the draft of the website.